Inviting someone by email to an artifact when that person belongs to another organization under the same parent organization is governed by an organization setting, which is off while unset. In the Claude Compliance API, that unset earlier state appears as `previous_value` equal to null. `GET /v1/compliance/activities` reports the change inside a `ClaudeOrganizationSettingsUpdated` activity, where the `updates` entry has the type `artifact_parent_organization_invites_enabled`.